**Which tools does the Midpage Legal Research plugin expose to Claude? Exact names, please.**

The Claude marketplace listing for Midpage Legal Research shows six tools:

- `search`
- `getCaseDocument`
- `analyzeCaseDocument`
- `analyzeCaseDocket`
- `searchLaws`
- `analyzeLaw`

Going by the names, two begin with "search", three begin with "analyze" and one begins with "get". Note the plural in `searchLaws` against the singular in `analyzeLaw`. These tools belong to a plugin that connects Claude to US case law, statutes, regulations and agency guidance, plus live dockets from federal and state courts, and that requires a Midpage account.